**Q: I read my Gmail and iCloud mail through Outlook on my PC. Since it all shows up in Outlook, Claude's add-in should work on those accounts too, right?**

No. Adding an account to Outlook does not make it work with Claude for Outlook. The add-in does not support Gmail, Yahoo, iCloud, IMAP, or POP accounts that have been added to Outlook, which rules out both of yours. On your PC there is also a limit on Microsoft's side: Microsoft states that Outlook on Windows does not support add-ins on these accounts. Claude for Outlook needs a mailbox on Exchange Online through Microsoft 365.